**Does a Claude API workspace limit replace the organization's limit?**

An organization's input-token rate limit continues to apply when one of its workspaces has an input-token limit of its own. The two operate side by side, and the workspace limit does not substitute for the organization's. In the Claude API this holds for both input-token limiter types: the one that counts cache reads, `input_tokens_per_minute`, and the one that does not, `input_tokens_per_minute_cache_aware`.